Cox Automotive is described in Anthropic's customer case study as the world's largest automotive services and technology provider. The company uses Claude through Amazon Bedrock, the AWS service by which it accesses Claude models, to generate tailored content across its portfolio of software solutions. According to the case study, this content helps dealers and consumers save time in three areas: marketing, vehicle merchandising and routine communications.